**Must you choose between browser control and desktop control?**

You don't have to pick one. A single Claude API request can offer the browser use tool and the computer use tool together in its `tools` array, provided the model accepts that computer use version, and your own tools or other Anthropic-provided ones can join them. No renaming is needed when a computer member or a custom tool shares a name with a browser member, as `screenshot` might. Each call says which toolset it belongs to through `toolset_name`.